The `daily_summary` listener, a TypeScript example script in the email-agent demo of Anthropic's claude-agent-sdk-demos repository, sorts the unread emails it has fetched (`unread`) with plain filters. It finds urgent mail, newsletters and emails with attachments, and then counts regular mail as the unread total minus urgent minus newsletters.

```typescript
const urgent = unread.filter(e =>
  e.subject.toLowerCase().includes("urgent") ||
  e.subject.toLowerCase().includes("asap") ||
  e.from.includes("boss@company.com")
);

const newsletters = unread.filter(e =>
  e.from.includes("newsletter") ||
  e.from.includes("noreply") ||
  e.subject.includes("unsubscribe")
);

const hasAttachments = unread.filter(e => e.hasAttachments);

const other = unread.length - urgent.length - newsletters.length;
```